**Can I reuse last year's `sk-ant-admin01-` key to pull activity once our linked org accepts Enterprise Frontier Safeguards?**

Don't count on it. For a Claude Console organization linked under a parent organization, create a fresh Console Admin API key after the Enterprise Frontier Safeguards (EFS) and Enterprise Data Controls terms are accepted, and read the Compliance API Activity Feed with that key. A key that predates the acceptance can fail with either "Insufficient scope: Activity Feed" or "Key not restricted to the organization". The new key has a deliberate limit: it is restricted to your own organization, so it cannot read the other organizations under the same parent.